Marisol is building a lobby kiosk for a coworking space. Members should be able to sign in to their own Zoom accounts on it, but the kiosk has no web browser. The OAuth flows guide in the partner-built Zoom plugin, part of the anthropics/knowledge-work-plugins repository, covers this case with Zoom's Device Authorization Flow and implements it in three steps.

First, the kiosk requests a device code from `https://zoom.us/oauth/devicecode`. Second, it displays the returned user code and verification URL on its screen. Third, it polls `https://zoom.us/oauth/token` repeatedly while the member opens that URL on a phone or computer, enters the code and approves access. Polling ends when the token endpoint returns an access token and refresh token, or when the device code expires. The authorization itself happens on the member's separate device.